Listing the environment of a dog-walking scheduler's pod on Azure Kubernetes Service (AKS), a new hire spots `AZURE_CLIENT_ID`, which appears nowhere in the pod's manifest. He plans to overwrite it with the GUID of the app registration that the team created for the Claude API.

He should leave it alone. With Entra Workload Identity, the `azure-workload-identity` webhook injects `AZURE_CLIENT_ID` from the Kubernetes service account's `azure.workload.identity/client-id` annotation. Its value is the managed identity's client ID, and it says who is calling. The Microsoft Entra token request sends it as `client_id`.

The GUID he found is `<APP_ID>`, the client ID of the app registration that stands for the Claude API audience. It says whom the token is for:

```python
"client_id": os.environ["AZURE_CLIENT_ID"],   # the caller
"scope": "api://<APP_ID>/.default",           # the audience
```

Neither value may replace the other, in either direction.